A staff development coordinator at a city library, Anselm, sends round a form each quarter to count the learning sign-ups in the library's Claude organization. Half the forms never come back, so he asks the library's developer for a more direct way.

The developer can use the Anthropic Python SDK, which lists an organization's Academy enrollments with the beta method `client.beta.organization.academy.enrollments.list(**params)`. The call goes to GET /v1/organizations/academy/enrollments and returns `SyncPageCursor[BetaAcademyEnrollment]`, in which each item is a `BetaAcademyEnrollment`. The method sits in the `enrollments` resource beneath `academy`, and it needs no ID as a positional argument. In the code, `client` is the SDK client and `params` stands for the method's keyword parameters.

```python
enrollments = client.beta.organization.academy.enrollments.list(**params)
```